**The no-compaction baseline**

The baseline run in the Claude Cookbook recipe "Automatic context compaction" (November 24, 2025) has a customer service agent process a ticket queue without compaction, so the conversation history is never summarized or cleared. It uses the Anthropic Python SDK and `claude-sonnet-4-6`. With 5 tickets in the queue and 7 tool calls required for each, the model makes 35 or more tool calls. Every result stays in the history, and by ticket #5 the context includes complete details from all 4 previous tickets.